SEP-2484, created on 2026-03-27, rejected the option of letting Model Context Protocol (MCP) conformance maintainers judge whether a SEP's tests are sufficient. Such a role would concentrate veto power in a group that was not elected to approve specification changes. The check falls to the SEP's sponsor instead. The traceability file, which maps each normative requirement to a check or a documented exclusion, lets the sponsor verify completeness without reading test code. Test code still receives the conformance repository's normal PR review.